**What arrived in the Developer Console on May 10, 2024**

On May 10, 2024, users of Anthropic's Developer Console gained a new tool for generating prompts. A reference answer in the evaluation set of the Claude Cookbook's RAG (retrieval augmented generation) guide, dated July 2, 2024, records the release and names the Developer Console as the place where it could be accessed. That release was Anthropic's prompt generator tool.